**Decision guide: what to change before the next test case**

After the Claude Cookbook's Python notebook for synthetic test data (Anthropic Python SDK, `claude-sonnet-5-5`) produces a first test case for a prompt template, two inputs to its helper `get_test_data` can be adjusted. One is `USER_EXAMPLES`, the list of earlier cases. The other is `planning_text`, Claude's written plan for inventing variable values.

**The case looks right and you want another.** Add the parsed values, held in the dictionary `extracted_variables`, to the examples and call the helper again:

```python
USER_EXAMPLES.append(extracted_variables)
result = get_test_data(prompt_template, USER_EXAMPLES, planning_text)
```

Claude is given the existing case, and the intent is that the next one differs from it in an interesting way. Read the output to confirm, since difference is a goal and not a promise.

**The case doesn't resemble your real inputs.** Change the plan. You might know, for instance, that your documentation uses numbered lines, or that customers write more formally. The helper appends the revised plan to the prompt and instructs Claude to follow it instead of composing its own.

**The plan has changed and you want a fresh start.** Discard the examples and keep the plan:

```python
USER_EXAMPLES = []
result = get_test_data(prompt_template, USER_EXAMPLES, planning_text)
```

**You are judging whether a question is hard enough.** In the notebook's customer support bot example, Claude's plan offers a standard. A good test question draws on more than one policy section and contains a wrinkle, for example an item bought on sale or a return made outside the window. Such a question separates careful reading of the policies from keyword matching.